The join config is the `config` argument passed to `joinMeeting` in the Zoom Meeting SDK React Native wrapper. It requires `userName` and `meetingNumber`. Among its optional fields, the Wrapper API Reference of the partner-built Zoom plugin for Claude highlights six: `password`, `zoomAccessToken`, `vanityID`, `webinarToken`, `joinToken` and `appPrivilegeToken`. The method that receives this config has the following signature:

```ts
joinMeeting(config): Promise<number>
```